The deployment is the unit of isolation for multitenancy in self-hosted Claude Managed Agents. Every tenant gets its own, complete with its own database, its own server API key, and its own workers. Workloads at different trust levels are handled identically, with one deployment per level. Typical splits are trusted versus untrusted code, or workers that reach systems that only some callers may use.